**Claude Opus 5: intended work and the size of its coding advantage**

Claude Opus 5 is built for complex agentic coding and enterprise work, and long-horizon agentic tasks are a particular strength. In coding, it is strongest on difficult jobs: multifile features, larger refactors and end-to-end feature work. Easier tasks such as single-turn edits also go well, although the difference from prior models is smaller on them.